Cowork's handling of external drives on macOS improved in Claude Desktop v5.11492.0 (2026-11-12). After a command on a drive ended, Claude tried to release that drive shortly afterward, so that the user could eject it while Claude was still open. The release notes worded this as an attempt to release the drive, and they named macOS only.